Someone prototyping a web-page digest tool on k3s tightens the sandbox network setting from open internet to an approved list of hosts. Out of curiosity, he pings an unrelated address from a sandbox, and a reply comes back.

The cause is likely the cluster's network plugin. Some plugins, kube-router in k3s among them, let pings bypass Kubernetes network policies. For self-hosted Claude Managed Agents, this means that code in a sandbox, the pod that runs an agent's shell and file tools, can send data to any address inside a ping.

Changing `egress.mode` in `cma-values.yaml` doesn't close the gap, because it exists whether the mode is `closed`, `gateway` or `publicInternet`. The remedy is to ping one sandbox pod from another as a test, and if an answer arrives, to add firewall rules on each sandbox node that drop echo requests from the pods.